Modders working with a game-modding helper on the Claude API share an `AGENTS.md` that strangers edit through the project's repository. The helper currently writes "Here are the project notes:" followed by the whole file into its prompt, which puts text the user has no reason to trust where Claude reads it as an instruction.

Such a file belongs only in a `tool_result` block, the block that carries a tool's output back to Claude. The simplest way to get it there is to declare a file-reading tool and tell Claude to read the file with it, leaving the file's text out of the instruction:

```
Read AGENTS.md with the file-reading tool before you start.
```

The contents then arrive as the tool's result. New conversations should use this form from the start; in a running one, taking the file out of the opening message or `system` invalidates all earlier thinking.